To guarantee which credential an Anthropic SDK client uses regardless of its environment, supply the credential in code when the client is created. The SDK takes the first source that yields a credential, in this order:

1. An argument to the constructor (API key, access token or credentials)
2. `ANTHROPIC_API_KEY` or `ANTHROPIC_AUTH_TOKEN`
3. `ANTHROPIC_PROFILE`, which names a configuration profile
4. The Workload Identity Federation environment variables
5. The active profile

Nothing in rows 2 to 5 can displace row 1, so the constructor argument is the one source that always wins.